An inventory of a company's remaining use of a deprecated Opus model should look beyond direct Claude API traffic. Calls may also run through Microsoft Foundry, through Claude Platform on AWS, through Amazon Bedrock (bedrock-runtime), or through either version of Claude Models on Google Cloud, one Google managed and the other Anthropic managed. Counting the Claude API itself, that makes six platforms, and they are the full set on which Claude Opus 4.5 is offered.